**A plugin change is reported, but no plugins are named**

Some Activity Feed events confirm that a Claude Tag Bundle's plugins changed without saying which ones. That's the case whenever `plugin_ids_incomplete` has no value. Events that do name plugins split them between `plugin_ids_added` and `plugin_ids_removed`, with a limit of 100 in each. The change itself is flagged by `plugin_ids` in the `updated_fields` of `ccr_agent_proxy_profile_updated`. Claude Tag's API is in beta, and organizations need Claude Enterprise to use it.